**Questions a lawyer might ask about policy-diff output**

These answers cover policy-diff, a skill in the regulatory-legal plugin of Anthropic's claude-for-legal GitHub repository. The skill diffs a regulatory change against an indexed policy library and reports the gaps.

**What appears at the very end of the output?**
A next-steps decision tree closes it. The skill has Claude follow the tree defined in the `## Outputs` section of the plugin's CLAUDE.md configuration.

**Does the skill choose the next step for me?**
No. Its job is to present the tree, and the lawyer selects the option to pursue.

**Are the options always the same?**
Five branches serve as defaults: draft the X, escalate, get more facts, watch and wait, and something else. Claude isn't locked into that list. The skill treats it as a place to begin and asks Claude to tailor the options to the particular diff.

**Will policy-diff write the revised policy?**
It won't. Identifying what needs updating is within its scope, and producing the updated language is outside it. The skill assigns drafting to policy-drafting or to a human.

**What if the regulation is unclear?**
The skill doesn't resolve ambiguous regulatory text definitively. Its instruction reads: "If the reg could be read two ways, say so and flag for counsel." The output should therefore disclose that two readings are possible and mark the point for counsel's attention.

**How is the skill started?**

```
/regulatory-legal:policy-diff
```

Its argument hint is a regulation name, or pasted regulation text or a summary.